**Q: What's in the variant manifest?**

The manifest that the design-space-explore skill builds in Anthropic's Claude for Manufacturing plugin has one row per CAD variant, whether or not that variant was generated. Each row carries these fields:

- `variant_id`: stable, and traceable to its parameter set.
- `parameter_values`: one entry per parameter in `parameters_varied`.
- `status`: one of `generated`, `regeneration_failed`, `skipped` or `hand_authored`.
- `properties`: whatever the model could compute, left absent where it couldn't.
- `source_ref`: the reference that lets every downstream score be traced back to the run.

The layout follows the plugin's shared contract file, `variant-manifest.md`.